Lena tests software for a language school whose course catalog is about to be translated. She has seen layouts that looked fine in review fall apart once real data arrived, and she wants the awkward situations settled before anyone writes code.

The `design-handoff` skill treats these situations as edge cases and makes them a part of the handoff. Found in the design plugin of Anthropic's GitHub repository anthropics/knowledge-work-plugins, the skill directs Claude to generate developer handoff specs from a design. It lists four edge cases:

- Minimum/maximum content
- International text (longer strings)
- Slow connections
- Missing data

The translated catalog is the second case. A course without a teacher's photo would be missing data. The skill also suggests that users mention edge cases themselves, since that helps Claude spec boundary conditions.